A developer on a real-estate listing assistant writes a small script to fetch conversation transcripts from a customer's bucket. It points at a plain HTTP endpoint and fails, although its IAM permissions look right. He also wonders why the policy lets an AWS service write to the bucket.

Both answers are in the bucket policy of the Enterprise Frontier Safeguards (EFS) Amazon S3 setup on Claude Platform. `RequireTls` denies `s3:*` to every principal, on the bucket and its objects, when `aws:SecureTransport` is `"false"`. The script must connect over TLS.

The second statement, `S3DeliversInventoryReports`, lets `s3.amazonaws.com` call `s3:PutObject` under `inventory/` and `safeguards-data/inventory/`, where S3 Inventory reports land. It applies only when `aws:SourceAccount` is the bucket's account, `aws:SourceArn` matches the bucket's ARN, and `s3:x-amz-acl` is `bucket-owner-full-control`. The statement grants the service nothing outside those two prefixes.